**Troubleshooting the Claude API Rust SDK**

These entries apply to the `anthropic` crate, which is currently in beta.

**The crate's interface doesn't match official examples.** Check which version got installed. Anything numbered 0.0.x is a community crate with its own interface, and the official SDK's first version is 0.1.0. An outdated toolchain or an old `rust-version` in the project causes `cargo add` to fall back to 0.0.x. Run `cargo remove anthropic`, fix the outdated setting, then re-add the crate.

**The build fails on a new machine.** Confirm Rust is at 1.94.1 or newer and that a C compiler is installed. Because the SDK is async only, the install pairs `cargo add anthropic` with `cargo add tokio --features macros,rt-multi-thread`. Admin API code additionally needs `cargo add anthropic --features admin`.

**A listing is incomplete.** Awaiting `list()` yields a single page. Replace `.await` with `.auto_pager()` and loop on `try_next().await?` so that the SDK retrieves every page.

**The API key isn't scoped to one workspace.** Identify the workspace in one of two ways. Call `.workspace_id("wrkspc_...")` on the params of every request, or attach a default header when creating the client:

```rust
let client = anthropic::ClientBuilder::from_env()
    .default_header("anthropic-workspace-id", id)
    .build()?;
```

The Admin API refuses that header, so a client built this way is unsuitable for Admin API calls.

**A stored value was cleared unexpectedly.** Look for `.or_null()` from `anthropic::OptionExt`. It turns `None` into an explicit `null` on a nullable field, which often wipes what was stored. Switching to `.or_unset()` omits the field when the value is `None`.